**Some AWS session names from our Claude apps gateway have equals signs and hex digits in them, and one ends in gibberish. Why don't they match the emails?**

The gateway encodes the names it gives per-developer assumed-role sessions, the ones created when `session_name` is set in an upstream's `assume_role` block. ASCII letters, digits, and the characters `_+,.@-` pass through unchanged. Any other character is written as `=XX` in hex, once for each UTF-8 byte, so a character that takes two bytes produces two such groups.

Length explains the gibberish: a name over 64 characters becomes a prefix plus a hash. An email that uses only the allowed characters and fits within 64 characters appears as is. Per-developer sessions on Amazon Bedrock upstreams require a gateway running Claude Code v2.1.281 or later.